A backend engineer put her API key in a dotenv file, asked Claude to create the agent for a sample spreadsheet app, and wants to know why that key isn't picked up. In the assistant-ui × Claude Managed Agents quickstart, the one-time provisioning step is:

```
ant apply --yes agents environments
```

It provisions the agent and the environment into `claude-lock.json`, and it does not read `.env`. It needs either `ant auth login` or an exported `ANTHROPIC_API_KEY`, so she logs in or exports the key in the shell before the command runs. It also requires ant 2.0 or later.

The `--yes` flag is there because the quickstart's CLAUDE.md expects Claude to run the command, and Claude has no terminal for answering ant's prompt.